**Bundle Domains in Claude Tag**

Among the beta organization endpoints of the Claude API is a group for Claude Tag, and one resource in that group is the Bundle Domain. A Bundle Domain is a network rule that belongs to a Bundle. It allows or blocks requests, and it applies in the sessions that can use that Bundle.

To read a single rule, a client calls Get Bundle Domain:

```
GET /v1/organizations/claude_tag/bundles/{bundle_id}/domains/{domain_id}
```

The path mirrors the ownership. The Bundle comes first and the rule is nested beneath it, so a request needs two identifiers. Both are strings, and their prefixes tell them apart:

| Path parameter | Identifies | Starts with |
|---|---|---|
| `bundle_id` | the Bundle | `capp_` |
| `domain_id` | the Bundle Domain | `apr_` |

A successful call returns a `BetaClaudeTagBundleDomain` object. Anthropic's example 200 response has eight top-level fields: `id`, `action`, `bundle_id`, `created_at`, `match`, `read_only`, `type` and `updated_at`. In it, `type` holds the value `"bundle_domain"`.

The two prefixes show up again in that response. Its `id` is `apr_01SvpyRQK3nN6eH9uhRA7n1q`, which has the form of a `domain_id`, and its `bundle_id` is `capp_011CZkZjLP1cWxj5EtMmdgbq`, which names the Bundle that holds the rule. A request for that rule would place the `capp_` value after `bundles/` and the `apr_` value after `domains/`.